**The repo scan flagged 30 lines. File them all as preserved thinking bugs?**

Not yet. Preserved thinking is the Claude API check, on models such as Claude Mythos 5.2, that a replayed `thinking` block's earlier conversation is unchanged. The output of `prefix_diff.py --scan` is a reading list of regex leads. Read each line, then confirm it with the API's response or with the pair diff, which compares consecutive captured requests:

```text
python3 shared/preserved-thinking-migration/prefix_diff.py captures/conversation-0001.jsonl
```

The reverse also holds: an empty scan does not prove compliance, because an application can express an edit in words the patterns don't know. The scan is optional. Reading prompt assembly, tool declaration, history management and the other risky code by hand is mandatory.